**Q: My list in Claude Code's agent view has gotten long and I keep arrowing through it one row at a time. Is there a faster way to find a session, or to rename one?**

Yes, on Claude Code v2.1.288 or later. The `Agents` keybinding context, which applies in the agent view opened with `claude agents`, includes four actions that require that version:

- `agents:find` (Ctrl+F) finds sessions by name, using the `n:` filter.
- `agents:rename` (Ctrl+R) renames the selected session.
- `agents:previousGroup` (Ctrl+Up or Meta+Up) jumps to the previous group header.
- `agents:nextGroup` (Ctrl+Down or Meta+Down) jumps to the next group header.

Meta means the Option key on macOS and the Alt key on Windows and Linux.